Claude Tag admins define four things in addition to credentials when they configure Claude for shared channels. Repository access sets which repos Claude can read and write to. Connectors are the tools and API keys Claude uses to do its job. Skills and plugins are folders of instructions, scripts and resources that Claude loads dynamically to improve performance on specialized tasks. Standing instructions are custom instructions and context for each channel.